# Worked example: tracing which agent wrote a memory on Amazon Bedrock

A developer using Managed Agents on Amazon Bedrock finds a memory at `/preferences/formatting.md` and wants to know where it came from. The Claude API's beta List Memory Versions endpoint returns the store's recorded changes, and one version includes these fields:

```json
{
  "id": "memver_011CZkZBJq5dWxk9fVLNcPht",
  "created_at": "2026-03-15T10:00:00Z",
  "created_by": {
    "session_id": "sesn_011CZkZAtmR3yMPDzynEDxu7",
    "session_thread_id": "sthr_011CZkZVWa6oJjw1rgXZpnBt",
    "tool_use_id": "sevt_011CZkZHLu7fYzm1hXNPeRjv",
    "type": "session_actor"
  },
  "memory_id": "mem_011CZkZ9X2dpNyB6YbtxvB6e",
  "memory_store_id": "memstore_01Wf3kQ8tZxB2mVr7HcJ4aNd",
  "operation": "created",
  "path": "/preferences/formatting.md",
  "redacted_at": null,
  "redacted_by": null
}
```

**What happened?** The `operation` is `created`, so this version records the memory's creation at the file-like path shown. It has not been redacted, which is why `redacted_at` and `redacted_by` are both `null`.

**Who did it?** The `created_by` type `session_actor` means that an agent made the write through a memory tool. Three IDs locate it. `session_id` (`sesn_...`) names the session, `session_thread_id` (`sthr_...`) names the thread whose agent made the call, and `tool_use_id` (`sevt_...`) is the ID of the call's `agent.tool_use` event.

**Which ID goes where next?** Prefixes keep the values straight: `memstore_` identifies the store, `mem_` the memory and `memver_` this single version. The `memstore_` value goes in the request path. The `mem_` value works as the `memory_id` query filter, which follows renames and keeps working after the memory is deleted. Passing the `sesn_` value as `session_id` returns only the versions that an agent of that session wrote.